At a publishing house, a review bot pulls the files of each new Claude Enterprise plugin version so that an editor can read its contents. The bot still lists plugins without trouble, but each attempt to fetch the files now fails with status `400`.

The bot calls this Plugins API endpoint:

```
GET /v1/organizations/plugins/{plugin_id}/versions/{version}/content
```

The `error_code` in the response explains the failure. If it reads `cmek_key_disabled` or `cmek_key_network_blocked`, the organization's customer-managed encryption key, the key that the publisher controls itself, is unavailable. A version's files are encrypted with that key, and archive downloads return `400` with one of those two codes while it is out of reach. Lists normally keep succeeding in that state, which is why only the download step broke. The bot should queue the pending versions and fetch them once the key has been restored.